At startup, only the metadata of each Agent Skill is pre-loaded into Claude's context, and the full `SKILL.md` is read once the Skill becomes relevant. Whether Claude finds the Skill at the right moment therefore rests on a short text. That text should name the Skill's function, spell out the triggers or contexts that call for it, and carry specific key terms such as "spreadsheets" or "PDF files". The place for it is the `description` field of the `SKILL.md` frontmatter, which makes Skill discovery possible.